A per-message effort change on Claude Fable 5.2 persists: the new level applies until another change replaces it. Per-message effort is a beta feature, enabled with the `mid-conversation-output-config-2026-07-01` header, that alters the effort level (how much the model thinks and how many tokens it uses) within a conversation and keeps the prompt cache. On platforms that lack it, set a new top-level `effort` value on the next request. That fallback can invalidate the cached messages.